A managing partner at a consultancy doubts that one rollout can cover several practice groups without taking most of a year. She asks for an example from a comparable business. Anthropic's case study on Athena Intelligence, a startup whose autonomous agent is powered mostly by Claude, includes one: a leading global professional services firm went to production across multiple practice areas in eight weeks. That is the upper end of the 4–8 weeks the case study reports for Athena's production deployments, against an industry standard of 6–12 months. The firm is not named. A technology lead there is quoted as saying, "Athena's not a tool anymore."